# Welcome note for engineers joining a Claude Sonnet 5.5 project

You will be working on a product that recently switched from Claude Sonnet 5 to Claude Sonnet 5.5 through the Claude API. These are the settings decisions you will run into in your first week.

**The prompts came over as they were, and the effort setting did not.** Prompts written for Claude Sonnet 5 should perform well on Claude Sonnet 5.5 without edits. Effort, the main control for how much the model thinks and therefore for quality, latency, and cost, has been recalibrated. A level such as `medium` yields a different amount of thinking than it did on Claude Sonnet 5, so we reran every level against our own evals before choosing.

**Where to start.** The levels are `low`, `medium`, `high`, `xhigh`, and `max`. The Claude API defaults to `high`, and `high` is the right opening choice for any feature that is neither agentic nor sensitive to latency. Our coding agent is agentic, so it follows another rule, which also covers multistep tool use: `medium` for well-specified tasks, and `high` when the task is harder or longer.

**Leave room in `max_tokens`.** Thinking is charged against `max_tokens` even when the thinking content never comes back to you. If you size the limit as though the request had no thinking, the reply can stop partway. Budget for the thinking plus the answer you expect. The coding agent uses 128,000, which is the maximum for Claude Sonnet 5.5, and streams its responses.

**Know when to pick another model.** If someone brings you the hardest kind of long-horizon work, recommend an Opus model, which is the better choice for it than Claude Sonnet 5.5.